`idle` is the state a Claude Managed Agents (beta) session must be in before UpdateSession (`POST /v1/sessions/{session_id}`) can change its `agent.tools` or `agent.mcp_servers`. Those two fields set the tools and the MCP servers for that session. The change is a session-local override, meaning it is confined to the session named in the path. UpdateSession is also the call that edits the session's `title` and `metadata`.